Claude Code takes little setup. Anyone who already has Claude Desktop has nothing to install: they sign in and open the "Code" tab. A terminal install of Claude Code takes roughly two minutes. Running the following command once is sufficient to begin working, and it generates a `CLAUDE.md` file from the repository:

```
/init
```